**How does Claude learn that it has a sandbox?**

Claude is told automatically that it has a sandboxed computing environment and that files and external resources are reachable only by invoking the provided functions. You do not have to write that text: the Claude API produces it whenever a request declares the computer use tool. As with regular tool use, the text you supply in `system` is not discarded, because it is used in building the combined prompt. The generated portion is the computer use-specific system prompt, a close relative of the tool use system prompt.